Going from a plain-language description of an automation to an executing Falcon Fusion workflow takes six steps in one Claude marketplace listing: finding real action IDs in the live API, writing YAML that has the right schema and CEL expressions, checking it against the Charlotte JSON schema, importing it to the user's CID, releasing it, and triggering a run. The listing says Claude performs all six when it uses the CrowdStrike Falcon Fusion plugin.